**Q: We run agents on the Claude Agent SDK and want session data persisted externally. Which option should I be looking at?**

Look at `sessionStore` in TypeScript or `session_store` in Python. That option configures external session persistence, and you set it in the options object when you start a session: `Options` for TypeScript, `ClaudeAgentOptions` for Python.

Three session-related options are easy to mix up, so it helps to see them together. `sessionStore` / `session_store` deals with persisting sessions externally. `resume` continues a stored session. `forkSession` / `fork_session` branches a session. If your question is about external persistence rather than continuing or branching a conversation, the session store option is the relevant one.